**Q: `ant beta:agents:versions list` wants an agent ID, and I'd rather not copy and paste one. How do I feed it from another command?**

Capture an ID in a shell variable, then pass it along. These two `ant` CLI commands show the version history of a Claude Managed Agents (beta) agent:

```sh
FIRST=$(ant beta:agents list --transform id -r --max-items 1)
ant beta:agents:versions list --agent-id "$FIRST" --transform '{version,created_at}' --format jsonl
```

In the first line, `--transform id -r` yields a bare ID and `--max-items 1` keeps the result to one, so `FIRST` holds a single agent ID. The second line lists that agent's versions. Its transform keeps only `version` and `created_at`, and `--format jsonl` prints each version as its own line of JSON.